Before web results enter Claude's context window, code execution can filter them. Doing so reduces token cost and improves performance for applications that search the web or fetch pages through the Claude API. Both the web fetch tool and the web search tool gained this ability on February 17, 2026, and it goes by the name dynamic filtering.